Lightweight evaluation, as Claude Academy's Claude 101 course describes it, means comparing Claude's output with work you have already done yourself, such as a dataset you analyzed manually. It offers two benefits. You develop intuition for how to work with Claude on the tasks that matter to you, and you learn where your review and refinement energy should go.